`ANTHROPIC_ENVIRONMENT_KEY` is the variable exported in the first line of a minimal `ant` CLI worker for self-hosted Claude Managed Agents. It holds the environment key, generated in the Console on the environment's page. The second line starts polling for the given environment:

```sh
export ANTHROPIC_ENVIRONMENT_KEY=sk-ant-oat01-...
ant beta:worker poll --environment-id env_... --workdir /workspace
```

A worker started this way has only the fixed built-in toolset (`bash`, `read`, `write`, `edit`, `glob`, `grep`) and does not mount memory stores.